`principal` and `scope` describe two independent things about an API key in Claude Admin API responses. `principal` is the identity that the key acts as. `scope` is where the key can work, and it has two forms. A key scoped to one workspace names that workspace:

```json
{"type": "workspace", "workspace_id": "wrkspc_..."}
```

A key scoped to the organization, which can work in several workspaces, has only a type:

```json
{"type": "organization"}
```